Last month a teammate of Lucía's cleaned up old records on the Claude platform and deleted a profile that was linked to one of their working areas. Now Lucía, who handles customer onboarding automation, is trying to link a profile to that area again, and the request is refused.

The response is `user_profile_cleared`, an HTTP 400 error in the Claude platform Workspaces API. It means that an earlier delete of a user profile removed it from the Workspace, and that a user profile can't be attached to that Workspace again. The error's details carry only the code:

```json
{ "error_code": "user_profile_cleared" }
```

The remedy is to create a new Workspace for the user profile. Lucía can do that with the Create Workspace operation, POST `/v1/organizations/workspaces`.